The Code of Conduct of anthropics/claude-for-legal, Anthropic's GitHub repository of reference agents, skills and data connectors for legal workflows, is based on an existing text. Under its "Attribution" heading, the file `CODE_OF_CONDUCT.md` states: "This Code of Conduct is adapted from the Contributor Covenant, version 2.1."